**Locating an S3 skills folder and its mount point**

Three questions come up about a skills folder stored in S3: which folder it is, which AWS Region its bucket is in, and where it is mounted in the sandbox. For a Managed Agents agent on Amazon Bedrock, the answers are the read-only strings `s3_uri`, `region` and `mount_path`, in that order. The Anthropic Terraform provider, a public beta, groups them under `skills.s3_mount` in its `anthropic_beta_bedrock_agent` data source.

```
skills.s3_mount: mount_path, region, s3_uri
```